Starting the approval for Linked billing is the job of a route on the application's own back end, and the "Link your Claude organization" button has to lead there. It does so through its `href` attribute. Anthropic's sample for this Claude Platform OAuth button (the service is in beta) uses the path `/claude/billing/link`, so the anchor opens like this:

```html
<a class="claude-button" href="/claude/billing/link">
```